**System prompt already asks for progress updates. Agent still goes silent for many tool calls in a row. Claude Messages API. What next?**

Track the silence in your loop and send a reminder. Count the tool-calling steps in which Claude produced no update, then send a turn-scoped system message asking for one. This is the fallback for turns that stay quiet after the system prompt has said when updates are wanted.

Progress updates are the short notes Claude writes between tool calls. Confirm that you're sending `thinking.display` as `"updates"` with the `thinking-display-updates-2026-08-18` beta, since their thinking blocks are empty by default. Some quiet stretches are expected: supported models such as Claude Opus 5.5 write fewer updates in long chains of calls and at higher effort.